**How to validate and package a plugin under create-cowork-plugin**

These are the steps that Anthropic's create-cowork-plugin skill (knowledge-work-plugins repository) gives Claude for Review & Package, the last phase of building a Claude Cowork plugin.

1. List each component that was created along with its purpose, and ask the user whether anything should be adjusted.
2. Check the structure with `claude plugin validate <path-to-plugin-json>`.
3. If the command is unavailable, for example when running inside Cowork, verify by hand:
   - `.claude-plugin/plugin.json`, the manifest, exists and holds valid JSON with at least a `name` field.
   - The `name` is kebab-case: lowercase letters, numbers and hyphens only.
   - Every component directory that the plugin references (`commands/`, `skills/`, `agents/`, `hooks/`) exists and holds the expected formats, `.md` for commands, skills and agents and `.json` for hooks.
   - Each skill subdirectory has a `SKILL.md`.

   Report what passed and what didn't, as the CLI validator would.
4. Fix any errors before going on.
5. Zip the directory into a `.plugin` file:

```bash
cd /path/to/plugin-dir && zip -r /tmp/plugin-name.plugin . -x "*.DS_Store" && cp /tmp/plugin-name.plugin /path/to/outputs/plugin-name.plugin
```

The archive must always be created in `/tmp/` and then copied to the outputs folder, since writing straight to outputs may fail due to permissions.

Take the file name from the plugin name in `plugin.json`. A plugin named `code-reviewer` is delivered as `code-reviewer.plugin`. In the chat, the file shows up as a rich preview in which the user can browse the files and press a button to accept the plugin.